`BetaWebhookSessionBudgetReachedEventData` is the Claude API's beta webhook data object for a session reaching its budget. Its `type` is the literal `"session.budget_reached"`, and it has four string fields: `session_id`, `organization_id`, `workspace_id` and `id`. The `id` field is deprecated, so handlers should read `session_id` to identify the session.

```text
type: "session.budget_reached"
organization_id: string
session_id: string
workspace_id: string
id: string
```